**Git hooks left on during plugin evals in older Claude Code builds**

Git hooks, credential helpers and other programs started by a repository's git configuration were left on during plugin eval runs when two conditions met: the installed git predated 2.31, and Claude Code didn't yet verify the git version. Newer builds halt in that situation with an "is too old for claude plugin eval" error and exit 1. The unchecked behavior applied to `claude plugin eval` in Claude Code releases earlier than v2.1.283.

```bash
claude update
```